**Q: An old tutorial has me using rerank-2.5. What exactly does it do, and is it still the one to pick?**

It is a Voyage AI reranker: a model that takes a query and a list of documents and returns those documents ranked by relevance to the query. You call rerankers with `rerank()`.

`rerank-2.5` is now the previous generation. Its successor, `rerank-3`, has the highest accuracy and is recommended for most applications, so start there. When latency and cost are the priority, choose `rerank-3-lite`, which is optimized for both and follows `rerank-2.5-lite`. All four rerankers have a 32,000-token context length, so that limit stays the same across generations.